**Q: My company requires zero data retention. I figured that pinning an older Opus in Claude Code on Bedrock takes care of it. Anything else?**

Pinning is only one of two required steps. Claude Opus 5.6 runs on Amazon Bedrock with prompts and responses retained unless your account is confirmed for zero data retention, so do both:

1. **Get confirmation.** Remain on Claude Opus 5.5 until your AWS or Anthropic account team confirms your account. In the same request, have them confirm that zero data retention is actually in effect in your account for Opus 5.5 and for every other model your Claude Code sessions use.
2. **Pin Opus 5.5 for your users**, by setting `ANTHROPIC_DEFAULT_OPUS_MODEL` in managed settings to an ID such as `us.anthropic.claude-opus-5-5` (without `us.` on Mantle).